# Long-horizon tasks: progress, handoffs and checks

A long-horizon task is one that runs through an extended session, such as porting a large test suite module by module. Claude's latest models handle such work with strong state tracking. They keep their orientation through incremental progress, making steady advances on a few items at a time. The ability stands out when a task spans multiple context windows or iterations, because Claude can record its state and pick the work up again in a fresh window.

The handoff between windows depends partly on the prompt. Suppose the agent harness, the program that runs Claude's loop, compacts context or allows saving it to external files, as Claude Code does. If Claude has not been told, it might sometimes start wrapping up as it nears the context limit. A few sentences address this: context will be compacted automatically, token budget concerns are no reason to stop early, and current progress and state should be saved to memory before the window refreshes.

The memory tool pairs well with context awareness for managing these transitions. Context awareness means tracking the remaining context window during a conversation, and it exists only on Claude Sonnet 4.5 (retired on Anthropic-operated platforms) and Claude Haiku 4.5.

Correctness is a separate concern from continuity. A closing instruction such as "Before you finish, verify your answer against [test criteria]" reliably catches errors, especially in coding and math. Leave it out for Claude Opus 5, which verifies its work well unprompted and can over-verify when told to check, adding tokens and latency.